**Nullable string fields on a workspace spend limit change**

Five optional fields that hold a string or null accompany the amounts when Anthropic's Compliance API reports a changed workspace-level API spend limit: `organization_id`, `organization_uuid`, `workspace_id`, `tagged_spend_limit_id` and `limit_action`. A sixth optional field, `created_at`, is typed as a plain string. Together with the two amount fields and `request_source`, they belong to the `workspace_spend_limit_updated` activity, modeled as `WorkspaceSpendLimitUpdated` in the response of `GET /v1/compliance/activities`.